`json()`, `iter_bytes()`, `iter_text()` and `iter_lines()` are available directly on the raw responses that `.with_raw_response` returns in the Anthropic Python SDK v1. In 0.x they could be reached only through the underlying `response.http_response`. The async client iterates with `async for`. The attributes `.headers`, `.status_code`, `.url`, `.request_id`, `.retries_taken`, `.http_response` and `.elapsed` did not change.

```python
# sync client
response.json()

# async client
await response.json()
async for chunk in response.iter_bytes():
    ...
```